**Attach Bundle: setup requirement and group direct messages (Claude Tag)**

Attach Bundle, in Anthropic's beta Organization API, attaches a Claude Tag Bundle to a Slack channel or a Slack workspace under two limits. First, the channel or workspace must already be set up, since attaching never sets a channel up. Second, a group direct message takes no Bundle, and a request to attach one there returns 400. A Bundle is a Claude Tag collection of instructions, Plugins, repositories, credentials and domains.

```
POST /v1/organizations/claude_tag/bundles/{bundle_id}/targets
```